After switching a task to a different model or moving jobs to the Message Batches API, a developer will want to keep an eye on Claude API spending, especially when working within the monthly credits included with a Claude Max, Ultra, or Team plan. The Claude Console has a page for tracking spend. It is called Cost, and its address is `platform.claude.com/spending/cost`.